The nightly report that Dario maintains for a logistics firm sorts bulk Claude requests into two piles, worked and failed. This morning the two counts did not add up to the number of lines in the results file.

His script misses two outcomes. In the results of a Message Batch from the Claude API, streamed by `GET /v1/messages/batches/{message_batch_id}/results`, each line has a `result` object, and its `type` takes one of four values: `"succeeded"`, `"errored"`, `"canceled"` or `"expired"`. The first carries a Message and the second an error response. The other two give the reason that processing was not attempted. Counting by `type` in plain Python covers every case:

```python
import json
from collections import Counter

with open("results.jsonl") as f:
    counts = Counter(json.loads(line)["result"]["type"] for line in f)

for kind in ("succeeded", "errored", "canceled", "expired"):
    print(kind, counts[kind])
```